A compliance officer at a lab that handles protected health information (PHI) has approved a handful of Slack channels for Claude, then learns that staff are messaging it privately, outside those channels. For Claude Tag, Claude in Slack, the fix on either a Team or Enterprise plan is to turn off `Allow direct messages` on the Claude Tag page. Every interaction then happens in channels, where the channel controls and deletion controls apply. The toggle covers group DMs as well. It matters because a one-to-one DM from a member who has connected a Claude account runs on that account, with their personal connectors. Turning DMs off does not keep members' own connectors out of channels, so she still has to review those separately. On a Team plan, a workspace where PHI may appear shouldn't have Claude Tag at all.